**Can Claude for Outlook schedule a meeting for five people?**

It can find the time and prepare the invite, and you do the sending. Ask something like "Find 30 minutes with Dana and the Fernwood team next week." Claude for Outlook checks free/busy availability for everyone whose calendar you are able to see, then proposes slots that respect working hours and existing holds.

The invite is drafted in Outlook's native appointment form with the attendees, subject, and agenda filled in. The add-in never sends invites, so you review the form and send it yourself.